**The `src` field of a declared MCP App icon**

`src` holds the image of an icon that an MCP server declares for Claude to show on an MCP App, and for Claude its value must be an inline `data:` URI. This TypeScript entry qualifies:

```ts
import { readFileSync } from "node:fs";

const icon = {
  src: `data:image/png;base64,${readFileSync("icon.png").toString("base64")}`,
  mimeType: "image/png",
};
```

Claude doesn't fetch an icon from a URL. A server that also serves other clients can keep an `https:` entry in the `icons` list for them, placed after the inline one.